An agent told on turn twelve to start answering more briefly does not need its system prompt rewritten. Editing top-level `system` on the Claude API changes the cached prefix and restarts the prompt cache, whereas appending the instruction leaves the prefix intact. The appended form is a message inside `messages` with `role: "system"`. When the text should not stay around, such as a note relevant to the current turn, a turn-scoped reminder using `clear_at` fits. Whether either is available varies by model.